Suppose an agent sent `tool_result` blocks on a Claude message thread, crossed the token trigger, and got back a summary next to some server tool blocks. What carries over to the new thread? The tool results are already reflected in the summary and need no resending. The server tool blocks and all prior messages are dropped. What remains is one `assistant` message, placed first, holding only the `compaction` block that beta threshold compaction (`compact_20260112`) returned.